Hundreds of gyms use the same Claude-powered class-scheduling assistant, and one chain wants a bucket that serves only its own traffic. The vendor's engineer notices an optional field, empty by default, and considers skipping it.

That field is `UserProfileId` in the Amazon S3 CloudFormation template for Enterprise Frontier Safeguards (EFS). When a bucket is for one customer of a company that offers Claude to its own customers, the stack must not be deployed without it. The value is that customer's user profile ID: "uprof_" followed by 1 to 58 letters, digits and "_". It goes at the end of the deploy command:

```bash
UserProfileId=uprof_011CZkZCu8hGbp5mYRQgUmz9
```

With a value, the stack's IAM roles accept only the calls that Anthropic makes for that customer. Left empty, they accept calls for the whole organization that `OrganizationId` names, which can include the vendor's other gyms.